Showing your screen to other participants and watching theirs are handled as separate jobs in the Zoom Video SDK for Web. That split comes from the screen-share guide in the partner-built Zoom plugin, which lives in the `anthropics/knowledge-work-plugins` repository. On the outgoing side, the method to call is `startShareScreen`. On the incoming side there are two choices, `startShareView` and `attachShareView`, either of which displays a screen someone else is sharing.

```javascript
await stream.startShareScreen(shareCanvas);          // send
await stream.startShareView(receiveCanvas, userId);  // receive
```